A roofing contractor wants to bid on a city maintenance contract and asks Claude to start on the technical narrative right away, since that is the part she knows best. The grant-rfp-writer skill in Anthropic's Small Business plugin, published in the GitHub repository anthropics/knowledge-work-plugins, sets a different order. Its drafting reference gives the rule "Mechanics first, prose second."

In practice, a compliance matrix comes before any writing. The matrix is a checklist of everything the solicitation (the agency's request for bids or applications) requires, and the submission is validated against it. The reference gives its reason directly: "A technically excellent response that misses a required form scores zero." For the contractor, the first job is listing the required sections, limits, forms and deadlines. The narrative about her crews and methods follows once that list exists.